A software company is spinning off its healthcare scheduling product as a new legal entity that will pay its own bills. Operations lead Rashid wonders whether adding one more project area to the parent company's Claude Console account would be enough.

It would not. A Workspace is a space inside one Console organization for separating API resources by use case. For a different legal entity, or for separate billing, the fit is a fully separate Console organization. A separate organization is independent of the existing one and has its own members, its own billing and its own Workspaces.

To get one, the person who will own it signs up with a work email address that isn't already registered with Anthropic. Rashid should choose that person first, because whoever signs up becomes the new organization's Primary Owner.